**Decision guide: push, hold, reposition or pause**

The content-strategy skill in Anthropic's Small Business plugin has a reference example about a vintage clothing boutique. It sorts product categories into groups after summarizing the shop's data as total revenue, a ranking of categories by revenue and share (slowest seller included), and the categories moving up or down month-over-month. The sample's choices run as follows.

**Is the category the bestseller, or gaining momentum?** The example places it under "Push hard (next 30 days)". Vintage leather jackets are the top earner at 27% of revenue, and 90s band tees are growing 12% month-over-month for 3 months. Each receives a "What to say" message, a recommended angle for the content and a timeline. For the tees, the message is "Nostalgia + authenticity. No reproductions, all vintage." and the timeline is to capitalize on momentum now and feature them weekly.

**Is it a solid performer in the middle of the ranking?** It goes under "Hold steady". High-waisted denim, third at 14% of revenue, gets this advice: "Maintain weekly rotation in feed; don't over-index."

**Does it bring in little revenue?** It belongs under "Reposition / pause", where vintage hats (3% of revenue) have three options:

- Bundle them with the bestselling leather jackets under the line "Complete the look".
- Offer 20% off to test demand.
- Pause them until the holiday season, for Christmas styling posts.

**Are its sales falling?** Vintage accessories, declining 8% month-over-month, also sit under "Reposition / pause". The example suggests bundling them or pausing them until Q4.